# Worked example: Spring PetClinic from Spring Boot 2.6 to 3.3

This example follows a development trial of the code-modernization plugin for Claude Code, from Anthropic's `claude-plugins-official` marketplace, on Spring PetClinic and its 7 services.

**Step 1: match the move to a command.** The plugin has three build commands, and its plan recommends one:

```
modernize-uplift <name> [source-version] [target-version]
modernize-transform <name> [module] [target-stack]
modernize-reimagine <name> [target-vision]
```

The first is for a newer version of the same technology, the second for a new technology adopted module by module while the old system stays running, and the third for a rebuild on a new architecture. Spring Boot 2.6 to 3.3 is a version move, which is what `modernize-uplift` covers.

**Step 2: pick the path.** A version move retains the code, so `extract-rules` and `review` are optional. The sequence `preflight`, `assess`, `uplift`, `verify` is complete. On a large system, `map` and `brief` contribute the unit order and an approved phased plan.

**Step 3: read the delta catalog.** This is the list of things the newer version breaks that the code actually uses. A catalog implying that most of the code must be rewritten makes the uplift command say so and point to `transform`. For PetClinic the catalog listed:

- 59 `javax` imports to move, spread over 10 files
- a request answering 200 on 2.6 and 400 on 3.3, verified by running both
- a Hibernate 6 identifier check, which came out safe
- a monitoring endpoint that Boot 3 dropped

**Step 4: the pilot.** The pilot, the first small unit to be built, went no further than the plan gate. The approved plan named a different service to go first, and the command held to the plan.